A gym's scheduling bot once booked a class series from half-finished arguments. Its loop streams responses from the Claude API, executes the strict tool `book_classes` as soon as the stream ends, and copies every content block into the following request.

Both habits are unsafe when streaming a strict tool call. The call's block can remain open with its input cut short, so the end of the stream doesn't prove the arguments are whole. The bot should check the stop reason, the value that says why the response ended, and run `book_classes` only when it is `tool_use`. If a block was left open, the bot leaves it out of the next request.

Fine-grained tool streaming (`eager_input_streaming` set to `true`) doesn't remove these rules. Even with it on, strict tool input can come in larger parts or all at once at the end of the call.